Portfolio managers (PMs) reading an analyst's morning note get the single item they need to hear as a headline right after the header. It is supported by 2-3 sentences explaining the key development and why it matters, plus a line on stock impact: price target, and rating reiteration or change. The morning-note skill in anthropics/financial-services, published by Anthropic, labels this opening item the Top Call.